**Elapsed-time clock: two parts and one cost**

The elapsed-time clock is a Claude Platform tradeoff lever for finishing agent runs sooner. It has two parts: tell the model that time matters, and show it how much time has elapsed. Runs took 7% to 47% less time in Anthropic's internal tests. The price was a few points of score, and the figures are directional, so measure both time and quality on your own workload.